Input/output token waste, context-window inefficiency and low cache-hit rates are the problems that one Claude marketplace plugin says it can identify in Claude usage patterns. Its listing adds that the same comprehensive audit surfaces standard optimization patterns, 11 of them. The component that runs this audit is `token-efficiency-audit`, which is included in the Token Efficiency Audit plugin.